Developers at a game studio keep telling their platform engineer that some prompts about in-game combat get stopped. The studio routes Claude through a Claude apps gateway to Amazon Bedrock, where a guardrail applies several filters. To find the culprit, she has been asking people to paste their prompts and guessing which filter reacted.

She can stop guessing by using `guardrail_trace`, which Claude Code 2.1.314 added on October 30, 2026 to Claude apps gateway Bedrock upstreams. An upstream is a backend that the gateway sends requests to. Once `guardrail_trace` is set on the Bedrock upstream, the gateway logs which Amazon Bedrock guardrail filter fired on a request.

The log leaves out the matched text. She will learn the filter responsible, but not the words that triggered it, so she still needs the developer's help when the exact wording matters.